A build job that Dmitri set up passes the whole failing log to an automated fixer, and on long logs the call is rejected as a bad request. The job posts to the experimental routine fire endpoint of Claude Code on the web, `POST https://api.anthropic.com/v1/claude_code/routines/{routine_id}/fire`, which starts a run of a routine, meaning a saved prompt with repositories and connectors.

HTTP 400 `invalid_request_error` from this endpoint has three causes. The `anthropic-version` header is missing or unsupported, the `text` field exceeds 65,536 characters, or the routine is paused. The link to long logs points Dmitri to the second cause, so he trims the log to 65,536 characters or fewer before sending it as `text`. If short requests failed too, he would check for a header such as `anthropic-version: 2026-10-21` (every version from `2023-06-01` on is accepted) and check whether someone had paused the routine.